**Q: My Claude Code plugin only works when another plugin is on, and it needs an API token from each user. Later I'd like it to offer a message channel too. Which keys cover that?**

Three keys in `.claude-plugin/plugin.json` do. `dependencies`, an array of strings or objects, names the plugins that must be enabled for yours to work. `userConfig` is an object defining values that Claude Code asks the user for when the plugin is enabled. `channels` is an array of objects declaring the message channels your plugin provides, and each channel is bound to one of the plugin's own MCP (Model Context Protocol) servers.

```json
{
  "name": "deploy-tools",
  "dependencies": ["secrets-vault"],
  "userConfig": {
    "api_token": {
      "type": "string",
      "title": "API token",
      "description": "Token for the deployment API",
      "sensitive": true
    }
  }
}
```